Graphite's AI code reviewer, powered by Claude, focuses on objective bugs and not on subjective suggestions. Anthropic's Graphite case study lists five kinds of issue as examples of what the reviewer addresses: function parameter ordering errors, copy-paste mistakes, security vulnerabilities, logic inconsistencies and best practice violations.